**Storing claude.ai project identifiers as plain opaque text**

A database column for projects pulled from the Claude Enterprise Compliance API should hold whatever string the API returned, with no logic attached to its first characters. Two forms turn up: classic projects, which bundle chats, use `claude_proj_`, and projects in the new projects experience use `chan_`. No conversion or separate route is needed for reads, since the chat, file, and project endpoints that look up a project by ID accept both. Save `is_coordinated` alongside the ID when the kind matters later.